Four flat fields were easy. Now a travel planner's Java backend needs Claude to return a trip containing a list of days, each holding a list of stops, with a note explaining every field. The developer wants working code to study before nesting maps several levels deep.

She is using structured outputs on the Claude API, which make Claude's response follow a JSON schema, and she builds hers as a raw schema with the Claude Java SDK's `JsonOutputFormat.Schema.builder()`. The `anthropic-sdk-java` repository contains a fuller example for this case. `StructuredOutputsRawExample.java` builds a nested schema that includes arrays and descriptions:

https://github.com/anthropics/anthropic-sdk-java/blob/main/anthropic-java-example/src/main/java/com/anthropic/example/StructuredOutputsRawExample.java

When she adapts it, the trip, day and stop objects each need `additionalProperties` set to `false`, since the rule covers every object in the schema. Unsupported schema features return a 400 error and must be removed.